**Briefing: migration, contacts and directory groups in Zoom Team Chat**

This briefing covers three tags of the Zoom Team Chat API (base URL `https://api.zoom.us/v2`) as listed in team-chat.md, an endpoint inventory in the Zoom plugin of anthropics/knowledge-work-plugins.

**Chat Migration.** The tag has seven operations. Five are POSTs under `/chat/migration/`:

| Path after `/chat/migration/` | What it migrates | Operation ID |
|---|---|---|
| `users/{identifier}/channels` | A chat channel | `MigrateAChatChannel` |
| `channels/{channelId}/members` | Channel members | `MigrateChannelMembers` |
| `messages` | Chat messages | `MigrateChatMessages` |
| `emoji_reactions` | Message reactions | `MigrateChatMessageReactions` |
| `users/{identifier}/events` | 1:1 conversation or channel operations | `Migrate1:1ConversationOrChannelOperations` |

The remaining two are GET lookups. `/chat/migration/mappings/users` returns migrated Zoom user IDs (`getMigrationUsersMapping`), and `/chat/migration/mappings/channels` returns migrated Zoom channel IDs (`getMigrationChannelsMapping`).

**Contacts.** All three operations use GET. Company contacts are searched at `/contacts` (`searchCompanyContacts`). The user's contacts are listed at `/chat/users/me/contacts` (`getUserContacts`), and one contact's details come from `/chat/users/me/contacts/{identifier}` (`getUserContact`).

**IM Groups.** Eight operations manage IM directory groups. On `/im/groups`, GET lists groups (`imGroups`) and POST creates one (`imGroupCreate`). On `/im/groups/{groupId}`, GET retrieves a group (`imGroup`), PATCH updates it (`imGroupUpdate`), and DELETE removes it (`imGroupDelete`). Membership lives at `/im/groups/{groupId}/members`, where GET lists members (`imGroupMembers`) and POST adds them (`imGroupMembersCreate`). One member is removed with DELETE `/im/groups/{groupId}/members/{memberId}` (`imGroupMembersDelete`).